A SQLite database can report its own tables and columns, which supplies the schema that a Text to SQL prompt for Claude needs. One query returns the table names, and a second statement per table returns its columns, where index 1 of each row holds the name and index 2 holds the type:

```python
cursor.execute("SELECT name FROM sqlite_master WHERE type='table';")
tables = cursor.fetchall()
for (table_name,) in tables:
    cursor.execute(f"PRAGMA table_info({table_name})")
    columns = cursor.fetchall()  # col[1] is the name, col[2] is the type
```

Here `cursor` comes from a `sqlite3` connection. The Claude Cookbook's Text to SQL guide of September 23, 2024 wraps these Python steps in a function named `get_schema_info(db_path)`.